**Why is `tags` an empty object?**

*Pulling local Claude Code sessions through the Compliance API. `tags` is `{}`. Causes?*

The `tags` object carries user-set labels, such as cost codes, from a local session's latest retained Claude API call. It comes back as `{}` in cases such as these:

* The session's most recent call was sent without tags.
* That most recent call was made in a claude.ai project.
* The Claude Enterprise organization that the session belongs to isn't eligible for tags.
* The organization uses a customer-managed encryption key.

The first two depend on the individual session, and the last two depend on the organization. If every session from one organization is empty, check eligibility and the encryption key first. These are examples rather than an exhaustive list.